A build engineer at a streaming company looks after a huge repository full of auto-generated files and copied-in third-party libraries. She is setting up Claude Code there and asks what to configure so that it works on the right files and runs the right checks.

Anthropic's December 17, 2026 article "The path to an AI-native SDLC: where and how to start" says Claude Code works on a very large monorepo (one repository with many packages), but that a larger repo needs more careful setup. Three of its recommendations fit her question. Give each area its own test and lint commands. Prevent reads of generated code and vendored code, the third-party code copied into the repo. Add a code intelligence plugin, so Claude can find symbols without a file scan. The article notes that Anthropic's large codebase guide has the settings.